Grace manages a small dental supply distributor. She linked one of her work tools to Claude months ago. After installing a new plugin she notices the tool now shows up in two places, and she worries that she has created a duplicate or must sign in again.

This can happen with Anthropic's Small Business plugin. A tool connected before the plugin was installed may be listed twice: once under the user's own connectors, and once on the plugin's Connectors tab. A connector is the link between Claude and an outside tool. Both entries are the same tool. Either one works, and the plugin uses whichever is authorized. Grace's existing connection is enough, because there is never a need to connect both.